Two cloud environments created with untouched network settings can end up opposite in Claude Managed Agents (beta). One made through the Claude Console form begins with **Limited** selected and no other access allowed. One made through an API create request with no network configuration receives `unrestricted` outbound access, bounded by a general safety blocklist. To get the mode you intend from the API, include the `networking` field in the request.